**Q: I've got a blank document open in Fusion already. I figure rfq-to-quote will still make its own rather than use mine. Is that so?**

That's correct. On path C2, the normal case where the estimating model is built from the customer's drawing, the `rfq-to-quote` skill in Claude for Manufacturing tells Claude to begin by creating a new Fusion document. The document is named for the inquiry, line, part and revision. This holds even when the open document is empty, and the reason given is that the open document is the user's. The skill also rules out building in a customer file or in an existing model, so the new document is the only place the C2 model gets built.